# One validation call on three platforms

The beta Managed Agents operation that validates a vault's MCP OAuth credential ends in the same path on each platform: `/v1/vaults/{vault_id}/credentials/{credential_id}/mcp_oauth_validate`. The base URL and the authentication differ. The endpoint lists three optional headers: `anthropic-version`, `anthropic-beta` (an array of beta names) and `anthropic-workspace-id`. All three calls below send the first two, with the values `2026-10-21` and `managed-agents-2026-04-01`.

On the Claude API, the request is an empty POST and the API key travels as a bearer token:

```bash
curl https://api.anthropic.com/v1/vaults/$VAULT_ID/credentials/$CREDENTIAL_ID/mcp_oauth_validate \
    -X POST \
    -H 'Content-Length: 0' \
    -H 'anthropic-version: 2026-10-21' \
    -H 'anthropic-beta: managed-agents-2026-04-01' \
    -H "Authorization: Bearer $ANTHROPIC_API_KEY"
```

Claude Platform on AWS uses a regional host and SigV4 signing with AWS keys. It also sends a session token and names the workspace in the `anthropic-workspace-id` header:

```bash
curl https://aws-external-anthropic.$AWS_REGION.api.aws/v1/vaults/$VAULT_ID/credentials/$CREDENTIAL_ID/mcp_oauth_validate \
    -X POST \
    -H 'anthropic-version: 2026-10-21' \
    -H 'anthropic-beta: managed-agents-2026-04-01' \
    --aws-sigv4 "aws:amz:$AWS_REGION:aws-external-anthropic" \
    --user "$AWS_ACCESS_KEY_ID:$AWS_SECRET_ACCESS_KEY" \
    -H "x-amz-security-token: $AWS_SESSION_TOKEN" \
    -H "anthropic-workspace-id: $ANTHROPIC_AWS_WORKSPACE_ID"
```

Google Cloud (Anthropic managed) places the project and the workspace in the URL, ahead of `/invoke`, and authenticates with an access token printed by `gcloud`:

```bash
curl https://claude.googleapis.com/v1/projects/$ANTHROPIC_GOOGLE_CLOUD_PROJECT/locations/global/workspaces/$ANTHROPIC_GOOGLE_CLOUD_WORKSPACE_ID/invoke/v1/vaults/$VAULT_ID/credentials/$CREDENTIAL_ID/mcp_oauth_validate \
    -X POST \
    -H 'Content-Length: 0' \
    -H 'anthropic-version: 2026-10-21' \
    -H 'anthropic-beta: managed-agents-2026-04-01' \
    -H "Authorization: Bearer $(gcloud auth application-default print-access-token)"
```

Someone porting a script between these platforms therefore changes the URL prefix, the way the request is authenticated and the place where the workspace is named. The vault and credential identifiers stay at the end of the path, and the version and beta header values stay the same.